**`autoUpdaterIdleRestartHours`**

`autoUpdaterIdleRestartHours` is a Claude Desktop key that administrators of third-party (3P) deployments use to install updates sooner. It applies to a device that is idle but has a Claude window staying in front. The value is a number of hours, and it should be lower than the enforcement window, which is the period after a download at whose end the app forces a restart. That window is 72 hours unless `autoUpdaterEnforcementHours` has shortened it.